In staging, a bike-share help bot on Claude Opus 5.6 happily accepts a one-reply instruction. In production every such request fails with `messages.3.clear_at: Extra inputs are not permitted`. The company's gateway turns out to be dropping a request header.

The instruction is a turn-scoped system message: a `role: "system"` entry with `clear_at: "next_user_message"` that stops reaching the model after the next user message. The feature is in beta, and that error is what the Messages API returns when the beta value is absent. The gateway must pass this header through:

```text
anthropic-beta: mid-conversation-system-clear-at-2026-08-21
```

The Python SDK takes the same value in the `betas` list of `client.beta.messages.create`. InvokeModel calls on Amazon Bedrock (`bedrock-runtime`) differ: the value belongs in the request body rather than a header.

```json
{ "anthropic_beta": ["mid-conversation-system-clear-at-2026-08-21"] }
```